`file.upload.count` is the number of files attached to a user turn in Claude for M365, the add-in for Excel, PowerPoint, Word, and Outlook. It sits on `agent.query`, the turn's root span sent to a custom OpenTelemetry collector, along with four related attributes. `file.upload.image_count` counts the attached files with MIME type `image/*`, `file.upload.document_count` counts documents, `file.upload.other_count` counts all others, and `file.upload.total_bytes` gives the total uploaded bytes. Custom collectors are available to Claude Enterprise organizations and direct-provider deployments.